**Q: I've been using Claude for a while and want to send people to my shared artifacts. I'm assuming my Claude profile's address puts the @ sign right after the domain, the way some social sites do. Correct?**

Not quite. Although the username is described as a unique @name, the link format that Anthropic shows for a Claude profile has no @ sign in it. The address places `/u/` between the domain and the username:

```
claude.ai/u/your-username
```

Here `your-username` stands for the name you picked. That link leads to your own profile, where you share your artifacts. Claude profiles and usernames are in beta on the Max and Ultra plans.